To exit quickly, a backend developer put a `break` in his message loop as soon as the final answer showed up. A teammate reviewing the pull request asked whether anything could come after that point.

Something can. In the Claude Agent SDK, `ResultMessage` marks the end of the agent loop, yet a small number of trailing system events, such as `prompt_suggestion`, can arrive after it. Code in either Python or TypeScript should iterate the stream to completion rather than stop at the result. He can act on the result when it appears and let the loop finish naturally:

```typescript
import { query } from "@anthropic-ai/claude-agent-sdk";

for await (const message of query({ prompt: "Summarize this project" })) {
  if (message.type === "result") {
    console.log(`Result subtype: ${message.subtype}`);
    // no break: trailing system events may follow
  }
}
```